When is the moment to save a Slack channel's conversations with Claude if Terraform is about to remove the channel from Claude Tag? It is while the channel's resource block still exists. Deleting the `anthropic_beta_claude_tag_slack_channel` block and applying wipes the channel's sessions irreversibly, so any transcripts you need should be exported beforehand. To tell which transcripts belong to the channel, use the identifier that they name it by, which is its agent ID. Claude Enterprise organizations are the only ones with the Claude Tag API, currently in beta.